A retired teacher who runs a book club has just added a domain plugin to Claude and is looking at an empty chat box. She owns a domain, keeps the reading list in Notion, and does not know what to type first.

Domain for Anything by WeInc comes with five starters, which are short prompts for beginning a conversation:

- "Connect my domain"
- "Point my domain to my Notion page"
- "Use my own domain"
- "Is this domain free?"
- "Is my domain working?"

The second one matches her goal directly. WeInc then issues the secure https certificate and gives her one DNS record to add where she bought the domain. Afterward, the last starter lets her ask whether the domain is working. She will need a WeInc account, which she can create free when Claude asks her to sign in.